No admin step is documented and the cost is not public, so Claude is told to leave out the first and describe the second as unconfirmed. What remains is a short setup: opting in to the vendor's Labs programme, Onshape Labs, and choosing Subscribe on the FeatureScript MCP Server app. The `custom-connector` skill in Anthropic's Claude for Manufacturing plugin uses this as an example of adding nothing to a documented setup row, and the system in question is Onshape, which publishes its own MCP.